Switching a self-hosted Claude Managed Agents server to an SMTP server that asks for no sign-in calls for removing both credentials, not one. Having neither is valid, because credentials aren't among the required email settings. A leftover name without a password, or a leftover password without a name, stops the server from sending email and in some cases keeps it from starting. Delete `mail.username` from the settings file, and stop supplying `mail.password` through `CMA_MAIL__PASSWORD`.